**We enabled context editing last week and I'd like proof that it's doing something. Is comparing token usage between requests my only option?**

There is a direct report. When a Claude Messages API request uses context editing (beta, header `context-management-2025-06-27`), the response includes a `context_management` field alongside `content` and `usage`. Its `applied_edits` array shows which edits were applied to that request, with statistics on the content and input tokens cleared:

```json
"context_management": {
  "applied_edits": [
    {
      "type": "clear_tool_uses_20250919",
      "cleared_tool_uses": 8,
      "cleared_input_tokens": 50000
    }
  ]
}
```

This example says tool result clearing removed 8 tool uses and 50,000 input tokens. For streaming responses, the same field comes in the final `message_delta` event.